**Q: I'm browsing the anthropics/commerce-agents repo on GitHub and see an "entertainment" folder under `examples/`. What is it?**

That folder holds ACME Tickets, a ticketing demo and one of four vertical demos in the repository, next to retail, travel and telecom. ACME Tickets runs both of the repository's agents: the storefront agent, which works with ticket buyers, and the merchant portal agent, which works with the seller. The two agents do not keep separate inventories. They operate over a single ticketing engine, so the portal's applied changes land on the same seats that the storefront sells. You can start the demo with `python scripts/run_demo.py entertainment`.